**Ten tools for events, API keys and environments**

Ten tools are available to Claude for working with a Fingerprint workspace. Two have names about events: `get_event` and `search_events`. Four concern API keys: `create_api_key`, `get_api_key`, `list_api_keys` and `update_api_key`. Environments account for three more, namely `create_environment`, `list_environments` and `update_environment`, and the remaining tool is `get_current_time`. Together they make up the tool set of the Fingerprint MCP Server, the fraud prevention connector listed in the Claude marketplace.